# How to bring your organization's own plugin to claude.ai and Cowork

These steps are for an Owner of a Claude Team or Enterprise organization.

**1. Identify your settings layout.** Open **Organization settings** and look at what it lists. A **Plugins & skills** page organizes the settings as tabs such as **Inventory**, **Marketplaces**, **Requests** and **Policy**. A **Library** group organizes them as separate pages such as **Plugins**, **Marketplaces**, **Requests** and **Policy**, and there the **Plugins** page lists what the **Inventory** tab would. If you see a **Skills** page beside **Plugins** and **Marketplaces** pages, you have an earlier layout, whose pages and controls can differ from the ones described here.

**2. Add the plugin.** Go to the **Inventory** tab or the **Plugins** page, which is where you add your own plugins. The plugin can come from a GitHub repository, a GitLab repository or a zip file.

**3. Set its availability.** Availability is also set from the **Inventory** tab or the **Plugins** page, and each plugin gets one of four options. It can be hidden, available for members to install, installed for everyone, or required. For a plugin that members should pick up only if they want it, choose available for members to install.

**4. Look after the source.** The **Marketplaces** tab or page lists the repositories and catalogs that your organization's plugins come from, each with its sync status. From there you can re-sync a marketplace or turn on automatic sync. When your organization no longer wants a repository or catalog, the same place lets you remove the source.